# Project log: bringing Lumen Studio's Google Cloud Storage bucket online

Kept by the Organization Admin of a company on Claude Platform that uses Enterprise Frontier Safeguards (EFS). Lumen Studio is a customer who holds their own bucket.

**Monday.** Lumen is onboarded, and Anthropic approved their user profile this morning. Both had to happen before bucket setup could begin.

**Tuesday.** Sent Lumen the supported Cloud Storage regions and the organization policies to check, since they need both before settling on a region. Asked for four values in return: a new bucket name, its region, their Google Cloud project number, and their project ID. Their first reply had only the project ID, so I asked again for the number.

**Wednesday.** Registered the bucket through the Admin API with `user_profile_id` set. The materials Lumen runs still came from the Claude Console: a Terraform file and two `terraform` commands that carry their user profile ID. Forwarded those with the Cloud Storage setup steps.

**Thursday.** Their engineer asked whether to work through every setup step. Only the Google Cloud steps are theirs, done with the file and commands from us. The remaining steps are ours, and any failure comes to us.

She also asked why her paths differ from other EFS pages, which show `<organization ID>/`. For a customer's Cloud Storage bucket, folders sit under `<organization ID>/<user profile ID>/`. That applies to the access they grant reviewers, to `safeguards-data/slab/`, and to `review-responses/`, where Anthropic reads their responses to Safety Cases.

**Friday.** Lumen confirmed at 14:05 that the setup ran. Cloud Storage grants need 10 minutes to take effect, so I activated the bucket with the Admin API at 14:15, the same way we activate our own. In the Console, the matching action is **Test setup**.